Workers that you run yourself may hold an environment key that a restored self-hosted Claude Managed Agents database doesn't contain, since keys created later than the backup are gone. Listing the environment's keys shows whether yours is missing. When it is, issue the workers a replacement for that environment with the `mint-key` subcommand of `cma-server-admin`:

```bash
echo "$ANTHROPIC_API_KEY" | ./cma-server-admin mint-key \
  -base-url http://127.0.0.1:8400 -env env_01595EKxaaTTGwwY3kyXdtbs -key-file -
```